# Team chat, annotated: "the new cert never showed up" on Docker Compose

The tunnel here is a Claude Enterprise MCP tunnel on Docker Compose, with a server certificate issued by the team's own certificate authority.

**Priya:** I put the renewed files in place five minutes ago, and the `mcp-proxy` log hasn't mentioned them.

**Tomás:** That's too long. `TLS certificate reloaded` appears within 2 minutes of writing the files. Is there a `reload cert failed` line?

**Priya:** No. What would that mean?

**Tomás:** With no reload after it, it would mean that the proxy is still serving the old certificate and the files need correcting. You have silence instead. How did you replace them?

**Priya:** With `mv`.

**Tomás:** That explains it. The proxy doesn't see a file that `mv` or `install` replaced. Create both containers again and they start with the new files. Next time, run this from the deployment directory, with `/path/to` pointing at the directory that holds the new pair:

```bash
sudo cp /path/to/tls.key data/tls.key && sudo cp /path/to/tls.crt data/tls.crt
```

**Priya:** And if I had used `cp` and the log were still quiet?

**Tomás:** Then the proxy didn't see the files, and you'd check that you wrote them to this install.

**Notes.** The log is read on each install of the tunnel, not on one alone. The check has a single exception, which is on Helm: pods in `Init` are deleted so that they restart, and the log check is skipped.